**A coworker says our service is already on Claude API version `2026-10-21` because we run a recent 1.x release of the Anthropic Python SDK. True?**

Your coworker is mistaken. Version 2.0.0 is the earliest `anthropic` release that uses API version `2026-10-21`, so a 1.x install isn't using it, however recent.

The reason is how the Python SDK assigns API versions. Every Claude API request uses one, and the SDK's requests use the API version that was current when its major version was released. A new API version arrives only with a new major version of the package. To get `2026-10-21`, upgrade to 2.0.0, following Anthropic's guide "Migrating to API version 2026-10-21".